**Q: All I want is to push our logo and an announcement to Claude Desktop through MDM. Will that override anybody's other settings?**

From Claude Desktop 18.19841.0, those two keys don't bring other keys with them. Some app-behavior keys make the app take related keys from the managed profile alone, but these ten have no related keys: `installedUpdateEnforcementEnabled`, `updateViaUpdatesHost`, `disableWslSessions`, `claudeCodeProcessWrapperEnabled`, `builtinBrowserClientCertificateHosts`, `remoteFileDownloads`, `organizationAnnouncement`, `deploymentLogo`, `disableConfigDeprecationWarnings` and `sshHostProgramsPreinstalled`. Claude Desktop takes the key that you set from the profile and ignores other sources for that key only. A profile still changes some behaviors on the device; for example, WSL sessions are refused unless machine policy sets `disableWslSessions` to `false`. On earlier versions, most app-behavior keys formed one group.